Switching Claude models can change how steep the saving on cached tokens is. Reading them costs 2.5% of the base input price on Claude Fable 5.2, Claude Fable 5.1, Claude Mythos 5.2 and Claude Mythos 5.1. It costs 5% on Claude Sonnet 5.6, Claude Sonnet 5.5, Claude Opus 5.6 and Claude Opus 5.5. Outside those eight models the general figure of 10% applies, so the prompt caching read rate has to be looked up per model.